**No Fusion, and I don't want to type in a feature list. Any other route in rfq-to-quote?**

Yes. The rfq-to-quote skill in the Claude for Manufacturing plugin has two options when Fusion is absent, and the second is to skip step 7, the design step that builds the internal estimating model. The line then has no geometry estimate at all. The hours ladder, the ranked set of bases that hours are derived from, starts at whatever rung exists for that line: recorded actuals if there are any, otherwise first principles. The basis is labelled, so a reader can see which one was used. Skipping step 7 does not skip the estimator's review, because the chain still stops at Gate 3.